**Questions and answers on the Supermetrics plugin beyond paid ads**

*Is Supermetrics Ads & Marketing Analytics only for advertising accounts?*

No. The plugin's entry in the Claude marketplace lists SEO (search engine optimization) and organic social, which is unpaid social activity, together with advertising analytics, marketing reporting, paid social and PPC (pay-per-click advertising).

*Which platforms does its listing name?*

Eight appear by name, followed by "150+ more". They are Google Ads, Meta Ads (covering Facebook and Instagram), GA4, TikTok Ads, LinkedIn Ads, Search Console, Shopify and HubSpot. GA4 is Google Analytics 4.

*Is there a skill that brings several channels together?*

The `briefing` skill does this once a week. It draws on ads, GA4, Search Console and a store or CRM (customer relationship management system) to produce a cross-channel marketing briefing. The listing gives "weekly briefing" as a phrase to use it for.

*What does that briefing contain?*

It has three parts: the single priority to fix during the week, an account of what is working, and what can be ignored.

*Can the plugin work with social media posts?*

The listing says it can. Social media scheduling and posting are included, and the two tasks named are scheduling social posts and replying to comments.

*Does it make changes without asking?*

According to the listing, its analysis is read-only and any change needs the user's OK.